The Meeting SDK Unreal 5-Minute Preflight Runbook, part of the partner-built Zoom plugin in Anthropic's knowledge-work-plugins repository, includes a warning about naming: "SDK/API names can drift by version; validate current names against docs/raw-docs before release." For Unreal, it lists the official docs at https://developers.zoom.us/docs/meeting-sdk/unreal/ and raw docs in the repo under `raw-docs/developers.zoom.us/docs/meeting-sdk/unreal/` and `raw-docs/marketplacefront.zoom.us/sdk/meeting-sdk/unreal/`.